**Q: We upgraded our research agent from Claude Fable 5 to Claude Fable 5.1 and left the Opus 5.5 advisor alone. Now requests fail. Bug?**

That's expected behavior. The advisor tool (beta) validates the executor, meaning the top-level `model` that does the work, against the advisor named in the tool definition. Claude Fable 5 accepts Claude Opus 5.5 as its advisor, but Claude Fable 5.1 doesn't, so the API returns a `400 invalid_request_error` naming the pair.

A Claude Fable 5.1 or Claude Mythos 5.1 executor works with exactly four advisors:

- `claude-mythos-5-2`
- `claude-fable-5-2`
- `claude-mythos-5-1`
- `claude-fable-5-1`

Switching to a different Opus version won't help, since no Opus, Sonnet or Haiku model can advise either of these executors. Change the tool's `model` to one of those four IDs.